The pair `git.commit_author_name` and `git.commit_author_email` determines whose name and address appear as the author of an agent's commits on a self-hosted Claude Managed Agents server. Left alone, they hold `Claude` and `noreply@anthropic.com`. Their environment variables are `CMA_GIT__COMMIT_AUTHOR_NAME` and `CMA_GIT__COMMIT_AUTHOR_EMAIL`. The two settings are meant to be set together, so a change of author supplies both a name and an email address.